**Allow the request failure handling and oversized Inference hooks bodies**

**Allow the request** is a failure handling option for Inference hooks, which only Claude Enterprise organizations can use. It matters for large requests because Anthropic counts a body rejected by your AI security server (the HTTPS service that returns allow or deny verdicts) as a webhook failure. With this option selected, the oversized prompt proceeds to the model and nothing inspects it. Transcripts arrive untruncated. The model's context window usually holds them under about 10 MB, but the protocol permits bodies as large as 64 MiB, so the server must accept large requests.